**I'm refreshing a bucket flagged as coming from an earlier setup template. What do I do if the new plan wants to replace something?**

Answer `no` and contact your Anthropic account team. Do the same if the plan fails or would destroy anything. For Google Cloud customer-owned storage under Enterprise Frontier Safeguards (beta), the update after **Test setup** or the activate request raises this flag goes as follows:

1. Add any new Anthropic accounts wherever you listed its accounts before.
2. In the Claude Console, click **Finish setup**, enter your project's ID, and download the file over the old copy in your folder.
3. Run `terraform init`, then your apply command with unchanged values.
4. After 10 minutes, click **Test setup** or activate again.